**Events in the Chatway WooCommerce plugin for Claude: which skill, and what kinds of callbacks?**

The skill is chatway-real-time-events, included in the WooCommerce Customer Support by Chatway plugin. It has two jobs: subscribing to Chatway MCP Events and handling the incoming event callbacks. The plugin's listing in the Claude marketplace gives five examples of those callbacks, which are new conversations, visitor messages, assignments, resolutions and human handoff requests. The listing introduces them with "such as," so they are offered as examples and not stated to be a complete list. The plugin's Chatway connector connects to mcp.chatway.app.